**Q: What controls which host the `ant` CLI sends requests to? I'd like to know every knob before I debug a routing problem.**

Two settings override the host in the Anthropic CLI (`ant`): the `--base-url` flag and the `ANTHROPIC_BASE_URL` environment variable. While debugging, check the CLI version and how the profile is chosen. From `ant` 2.17.0, a request that uses the `--profile <name>` flag ignores `ANTHROPIC_BASE_URL`, so the variable has no effect on that call. Selecting the profile through the `ANTHROPIC_PROFILE` variable is different, because `ANTHROPIC_BASE_URL` still wins there. Also keep in mind that `ant beta:worker` ignores `--profile`, so passing the flag to that command doesn't neutralize the variable.